**Once the BAA is signed, can PHI go through any Claude API feature?**

Only through eligible ones, and a signature is just one of two prerequisites. The Claude API supports HIPAA-ready integrations for organizations that handle protected health information (PHI). You need a signed Business Associate Agreement (BAA) and a HIPAA-enabled organization. With both in place, you can use supported API features to process PHI while supporting your organization's HIPAA compliance.

On the Claude API (`api.anthropic.com`), HIPAA readiness applies to the features that Anthropic's feature eligibility table lists as eligible. Beta features are generally not covered under the BAA unless the table explicitly lists them, and Enterprise Frontier Safeguards (EFS) is not covered, so PHI must not be sent to a workspace that uses EFS.